**iOS Common Issues (Zoom plugin, contact-center skill)**

iOS Common Issues is a troubleshooting page in the contact-center skill of the Zoom plugin for Claude, a partner-built plugin in the GitHub repository anthropics/knowledge-work-plugins. The plugin helps with planning, building and debugging Zoom integrations. Each of the page's five entries states a cause and a fix. The entries cover a service that starts without its view ever appearing, a session broken by the app moving between background and foreground, a rejoin that fails after the rejoin URL arrives, duplicate or stale channel sessions, and error callback signature drift.

```
partner-built/zoom-plugin/skills/contact-center/ios/troubleshooting/common-issues.md
```